**I heard `/write-query` avoids table aliases like `a`, `b`, `c`. Is that actually one of its rules?**

Yes, it is one of four readability rules in the `/write-query` skill of Anthropic's Data Analyst plugin. The skill tells Claude to alias tables with meaningful short names, "not just `a`, `b`, `c`". The other three rules concern comments and layout. Comments should explain the "why" for logic that is not obvious. Indentation and formatting should be consistent. Each major clause should go on its own line.